An allowlist of permitted values can reject input that looks correct if the input ends in an invisible character, as this Python snippet shows:

```python
allowed = {"daily", "weekly"}
"weekly\n" in allowed  # False
```

Tool-handling code written for Claude Haiku 3 or Claude Haiku 3.5 can run into this after switching to Claude Haiku 5.5. The reason is that trailing newlines in tool call string parameters are retained from Claude 4.5 onward, so any exact comparison on those strings needs to tolerate them.